**Linking a tool result to the call Claude requested**

Claude needs to know which of its tool requests a returned result belongs to. Every tool use block that Claude sends through the Claude API has an ID, and the answer has to repeat that same ID. If Claude's calculator request for 10 + 10 has the ID ab3, the result 20 goes back labeled ab3. The field of the tool result block that carries this matching value is `tool_use_id`.

```python
{
    "type": "tool_result",
    "tool_use_id": "ab3",
    "content": "20",
    "is_error": False
}
```